An airline's customer-messaging platform uses the Claude API directly, and its organization is on the Custom usage tier. A developer building an internal cost dashboard wants to draw a red line at the monthly ceiling, but the published amounts cover only Start ($500 USD), Build ($1,000 USD) and Scale ($200,000 USD).

No amount is listed because organizations on the Custom tier have no monthly spend cap, the per-calendar-month maximum that the other three tiers carry. Limits for a Custom organization are arranged with its account team, so that team is the place to ask which limits the dashboard should reflect.

The label alone can mislead on two platforms. On Claude Platform on AWS and Claude Models on Google Cloud (Anthropic managed), the Claude Console shows Custom tier for every organization, and the Start, Build and Scale caps still apply there.